**Q: I remember `permission_prompt` hooks not working in the VS Code extension. Now mine fires even while I type. Did something change?**

Yes. Before Claude Code v2.1.233, this `Notification` type didn't fire in sessions that send permission requests to the Agent SDK's `canUseTool` callback, which is how Claude Desktop and the VS Code extension host Claude Code. From v2.1.233 it fires there, with timing that differs from terminal sessions. The hook runs about six seconds after Claude asks for permission, and typing doesn't defer it. If you answer sooner, or a `PermissionRequest` hook does, `permission_prompt` doesn't run at all.

To switch it off in these sessions, set `CLAUDE_CODE_DISABLE_PERMISSION_PROMPT_NOTIFY_HOOKS` to `1`.